The Built with Opus 4.7 Claude Code hackathon was a virtual event, and Anthropic published interviews with its winners on June 15, 2026. Medkit, by Bedirhan Keskin, took first place. Wrench Board, by Alexis Chapellier, came second, and Maieutic, by Paula Vásquez-Henríquez, came third. Across all the winners, the projects addressed six areas: medical training, electronics repair, computer science education, interactive play, home repair and factory maintenance.